A dashboard at a video hosting company sometimes flags fresh access events as missing from the signed record. The developer had stored the signed summary response for a while to cut down on requests.

The stored response is the cause. The dashboard reads checkpoints from the Access Transparency transparency log, a beta part of the Claude Platform Compliance API. Each checkpoint states the log's tree size, and a new one is published whenever the log grows. A stale copy hides the current size, so Access Transparency events that were just served look uncovered.

A checkpoint must never be cached, and it is served with `Cache-Control: private, no-store`. The dashboard should call `GET /v1/compliance/transparency_log/checkpoint` each time it needs the latest state. Durably saving the last verified checkpoint for later consistency checks is a separate practice, and that saved copy does not stand in for the current one.